**Our staging and production organizations send different header sets to the same Inference hooks server. Why would that be?**

Only one of the three header groups is constant. Every Inference hooks request to your AI security server (the verdict service of a Claude Enterprise organization) carries these fixed headers:

```
Content-Type: application/json
User-Agent: anthropic-dlp/1
Accept-Encoding: identity
```

The other two groups depend on configuration. Custom request headers appear only if an administrator configured some. The `webhook-*` signature headers appear once the organization has a signing secret. When two organizations differ, compare those two settings: one may have custom headers that the other lacks, or one may not have a signing secret yet.